To add generated footage, voiceover and music to an animation begun in Claude, a user can move the work to Runway, the creative AI platform listed on the Claude Marketplace. Work that starts in Claude gets finished there by way of an export. The animations that Runway's listing describes exporting in this way come from Claude Motion.